**Q: What's on Claude's Plugins page? Tabs, buttons?**

The claude.com changelog entry announcing the Plugins page describes it as having search, an Add option, and four tabs: all, connectors, skills, and other. Connectors and skills each get a tab of their own, and no tab in that list is named plugins. The page's stated purpose is to be one place to find, add, and manage skills, connectors, and plugins, both on the web and in the Claude desktop app. At the time of that entry, it was starting to reach Team plans, with Enterprise plans set to follow in the coming weeks.